`Flags` is the second sheet of the Excel workbook from the tabular-review skill in Anthropic's corporate-legal plugin. It lists one row for each cell flagged `unclear` or `needs_review`, under the columns Document, Column, State, Value (if any), Quote, Location and Note. The skill's Excel Output Spec describes it as the verification work queue and says to sort it by column so that the reviewer can batch similar judgments.